**Q: My habit is to add a line to CLAUDE.md every single time Claude Code gets something wrong. A teammate says I'm overdoing it. Who's right?**

Your teammate. The recommended approach for Claude Code's `CLAUDE.md`, the project notes file prepended to every turn, is a "two strikes" rule: write a note only the second time you have to correct Claude on the same thing. A first-time issue is usually a one-off, and a note about it would take up context-window space on every message afterwards.

Timing matters too. Update the file right after the session in which you had to make that second correction. The fix is still fresh at that point, and writing it down takes about a minute.